Before handing a read-only role to an internal inventory script, the developer of a fleet-tracking product asks what configuration the script will see and whether secrets come along. On Claude Platform on AWS, the `Get*` and `List*` wildcards in the managed IAM policies `AnthropicReadOnlyAccess`, `AnthropicInferenceAccess`, and `AnthropicLimitedAccess` expose settings and records. These include agents, environments, vaults, webhooks, every user profile in the account, registered encryption key ARNs and metadata, telemetry destinations, and the organization's usage and cost data. The organization's Activity Feed is readable too if the Compliance API is on.

Four kinds of value are never exposed by these wildcards: vault credential secrets, webhook signing secrets, encryption key material, and the header values of telemetry destinations. The script can therefore catalog a webhook without seeing its signing secret.